**Can I save the Claude Tag Notion connector first and pick channels later?**

*My plan was to save the Notion connector now and switch it on for one team's channel afterwards. New connectors start off everywhere until I enable them, right?*

No, it's the reverse for the first one. In Claude Tag, the first credential you add for a service such as Notion from the Claude's connectors tab is on in every workspace and channel as soon as you save it. If you want narrower reach, such as that one team's channel, sort out where the new connector applies before you click Connect to save it.